Retrieval works for Henrik, a solo developer making a chatbot for a startup directory: his database returns relevant articles as a string. What he has not settled is where in the request to Claude those articles belong.

The March 2024 Claude Cookbook tutorial on retrieval-augmented generation (RAG) with MongoDB puts them in the user message, together with the question. Using the `anthropic` Python library:

```python
response = client.messages.create(
    model="claude-opus-5-5",
    max_tokens=1024,
    system="You are Venture Captital Tech Analyst with access to some tech company articles and information. You use the information you are given to provide advice.",
    messages=[{
        "role": "user",
        "content": "Answer this user query: " + query
                   + " with the following context: " + search_result,
    }],
)
```

`query` is the user's question and `search_result` is the compiled text of the retrieved articles. `max_tokens=1024` sets the maximum token limit for the generated response, while `system` describes the role. Henrik concatenates question and context into one `content` string.